The RavenDB MCP diagnostics server, listed as a plugin in the Claude marketplace, has to be pointed at a RavenDB cluster first. After that step, an AI agent can inspect six kinds of state through it: cluster, database, index, task, storage, and performance. The agent can also look at logs, support packages, and read-only data.